"Cluster by theme - not by source" is step 2 of the Field monitor prompt in Claude Managed Agents. It directs the agent to group the posts it found by idea, and to name each group, or cluster, after the claim or shift it represents. The prompt contrasts a good name with a poor one: "inference-time scaling beats more params for reasoning" is wanted, and "5 papers about o-series models" is not.